Updating the worker is the preparatory step for one Claude Managed Agents (beta) feature before it is paired with async tools, and that feature is self-hosted sandboxes. Once the worker is updated, the combination is supported. A team planning the move can also keep using OpenTelemetry spans, scheduled deployments, web fetch, MCP servers, defined outcomes, workflow runs, subagents and advisors, session budgets and permission policies, since each of them works in a session with async tools.